**My MCP App shows results in cards, and I was about to hardcode a gray fill with a 1px border. Is there a more Claude-like recipe?**

There is, and it needs no hardcoded values. Claude's host client passes style tokens to MCP Apps as CSS custom properties, and the design guidelines style a card with four of them:

```css
.card {
  background: var(--color-background-secondary);
  border-color: var(--color-border-primary);
  border-width: var(--border-width-regular);
  border-radius: var(--border-radius-md);
}
```

The fill comes from the secondary background, and the outline takes the primary border color. `border-width-regular` resolves to `0.5px` rather than the 1px you planned, and `border-radius-md` gives 8px corners. Both color tokens adapt automatically to light and dark mode.